**Fetching a deployment run with a gcloud access token**

The command `gcloud auth application-default print-access-token` prints a token that can authorize a request for a Managed Agents deployment run, the stored record of a single deployment execution. The project and workspace ID are written into the URL path:

```bash
curl https://claude.googleapis.com/v1/projects/$ANTHROPIC_GOOGLE_CLOUD_PROJECT/locations/global/workspaces/$ANTHROPIC_GOOGLE_CLOUD_WORKSPACE_ID/invoke/v1/deployment_runs/$DEPLOYMENT_RUN_ID \
    -H 'anthropic-version: 2026-10-21' \
    -H 'anthropic-beta: managed-agents-2026-04-01' \
    -H "Authorization: Bearer $(gcloud auth application-default print-access-token)"
```

That request is how the beta Get Deployment Run endpoint is called on Google Cloud (Anthropic managed).